File scope in the Claude Files API is the workspace where the upload happened. Files are not tied to an end user, conversation or session, and any request in that workspace can reference any of them by `file_id`. An ID arriving from an untrusted source could therefore point at any file in the workspace, and it must never be accepted.